Reading token usage or spend on Claude Models on Google Cloud (Anthropic managed) means sending requests to the organization-level base URL with Google Cloud credentials. Available there are the beta usage and cost analytics endpoints and one older report, `GET /v1/organizations/usage_report/messages`; its legacy counterpart for cost is not offered. Among the predefined roles, the single one that carries the permissions for these calls is `roles/claude.admin`.